A tool call cannot be spoken aloud, so in a voice turn built on Claude the wait lasts until the first text arrives. In a streaming chat, either text or a tool call ends the initial wait, once any thinking is done. Both cases usually come down to the same metric, time to first visible output (TTFT), with voice counting only text as that output.